**Q: I received a program marked as GPL v3, but it carries an extra restrictive term that isn't among section 7's six permitted kinds. Am I stuck with it?**

You may remove it. Section 7 of the GNU GPL v3.0, which THIRD_PARTY_NOTICES.md in anthropics/skills reproduces for FFmpeg 7.0.2, treats every non-permissive additional term outside those six kinds as a "further restriction" within the meaning of section 10. If the Program, or any part of it, has a notice that it is governed by the License along with such a term, the term can be removed. Relatedly, if a license document contains a further restriction but permits relicensing or conveying under the GPL, you may add material under it to a covered work, provided the restriction does not survive that relicensing or conveying.